**Q: Is Dispatch in Claude Cowork gone for everybody, or just some plans?**

It is gone for everybody. Anthropic's Claude changelog entry dated December 11, 2026, titled "Dispatch in Claude Cowork is now retired," says the feature is retired for everyone. The entry carries the "Deprecated" label, lists Claude as the product, and names Desktop as the affected surface. The same entry adds that you can still save your Dispatch data from the Claude Desktop app, but only for a limited time.